**Validating or deleting an external key from Python**

To validate an organization's external key, the Anthropic Python SDK posts to the key's path with a `/validate` suffix, /v1/organizations/external_keys/{external_key_id}/validate, and produces an `ExternalKeyValidateResponse`. To get rid of the key, it sends an HTTP DELETE to /v1/organizations/external_keys/{external_key_id} and produces an `ExternalKeyDeleteResponse`. Both operations are beta and need just the external key ID. Their method names are `validate` and `delete`, on `client.beta.organization.external_keys`.

```python
check = client.beta.organization.external_keys.validate(external_key_id)
removal = client.beta.organization.external_keys.delete(external_key_id)
```